**`getRunningContext()` and its values in the Zoom Apps SDK**

`zoomSdk.getRunningContext()` returns `runningContext`. In the Zoom plugin's Layers API reference (anthropics/knowledge-work-plugins), `inMeeting` is the default sidebar panel, `inImmersive` is immersive mode (team or presentation), and `inCamera` means the app is running as a virtual camera with off-screen rendering. Calling `runRenderingContext()` changes the value automatically. Calling `closeRenderingContext()` sends the app back to the sidebar, where the context is `inMeeting` again.

```javascript
const { runningContext } = await zoomSdk.getRunningContext();
await zoomSdk.closeRenderingContext();
```